Terraform 1.5 or later, with AWS provider 5.x or 6.x (`>= 5.0, <= 6.75.0`), applies the Amazon S3 setup for Claude's Enterprise Frontier Safeguards (EFS). Place the Claude Console's file, unmodified, in a directory that holds nothing else, and give each bucket its own directory. Using credentials for the AWS account that will own the bucket, run the commands below (bash or zsh), reading the plan before you apply it. Substitute another region if the Console's command names one.

```bash
terraform init
AWS_REGION=us-east-1 terraform apply -var "bucket_name=<bucket name>" \
  -var "organization_id=<organization id>" -var "region=us-east-1"
```

Finish by pressing "Test setup" in the Console.